Billing for customer-owned storage in the Enterprise Frontier Safeguards (EFS) beta comes from your cloud provider, not from Anthropic. Anthropic doesn't charge for the feature, which keeps workspace data in an Amazon S3 or Google Cloud Storage bucket in your account. The provider bills you for storage, reads, writes, and key operations, and adds any applicable network transfer.